**The Anthropic SDK's `conversation_id` option**

`conversation_id` is an Anthropic SDK option that changes the OpenTelemetry span attribute `gen_ai.conversation.id`. In a Claude Managed Agents session, that attribute holds the session thread ID, and the option replaces it with your own conversation ID. The name differs in some SDK languages:

| SDK language | Option |
| --- | --- |
| TypeScript, Java, PHP | `conversationId` |
| C# | `ConversationId` |
| Go | `option.WithOpenTelemetryConversationID()` |